At a used-book shop, staff describe a volume over a few exchanges, and `claude-haiku-5-5` answers with an edition, a condition grade, and a suggested price. The Python script behind it digs the text out of each reply and runs it through hand-written parsing code, and a TypeScript version does the same.

Both versions keep the chat in a message thread, a beta feature (header `message-threads-2026-08-12`) that stores the conversation on the server so each turn sends only new messages. The SDK helper for threads can do the parsing. The developer supplies the output format when creating the helper, then runs a turn with one call that has the same name in Python and TypeScript:

```
thread.parse(...)
```

That call returns the parsed structured output for the turn. It follows the format from creation time, and a later turn in that thread can't change the format.